**Q: Admin here. I dropped `managed-mcp.json` onto machines while people had Claude Code open. Does it take effect right away?**

Don't count on it taking full effect in sessions that are already running. Claude Code 2.1.326 (November 16, 2026) changed the handling of a `managed-mcp.json` file added mid-session, so that it may apply at the next check. For the file to apply in full, open sessions have to be restarted, so ask your users to do that.

The same release added a message that explains why MCP servers stop loading when an administrator adds `managed-mcp.json` during a session, so users on that version may see it before they restart.